Claude usage credits bought directly from Anthropic are refunded in four situations, although usage credit purchases are otherwise non-refundable as a rule:

- The user upgrades to a Team plan in place.
- The user moves the personal account to an organization, for example with Bring what you can.
- The user closes the personal account with Start fresh.
- The account closes at a domain claim deadline.

Credits that have already been used are never refunded in any of these cases.